**No errors after adding `cache_control`, so caching works, yes?**

*The Claude API accepted my TypeScript requests without complaint. I'd like to close the ticket.*

A successful response doesn't show that the cache was read, since prompt caching can break silently. Send repeated requests with an identical prefix and look at the count of tokens served from the cache:

```typescript
console.log(response.usage.cache_read_input_tokens);
```

A value above zero means that tokens are coming from the cache. Zero across those repeated requests means that a silent invalidator is at work: something changes the prefix without raising any error. Caching is a prefix match, so any byte change invalidates everything after it. Look for `Date.now()` or a UUID in the system prompt, non-deterministic key ordering, or a varying tool set.